**How the gateway knows which sandbox is calling**

On Kubernetes, the self-hosted Claude Managed Agents egress gateway relies on a pod's address to tell which sandbox sent a request. A cluster network that alters those addresses on the way breaks this requirement, and kube-proxy's `--masquerade-all` option is one setting that alters them. Suspect such rewriting first when failure is total rather than limited to certain hosts, with each request answered by a `503` error.